Single sign-on (SSO), Directory Sync, AuthKit user management, role-based access control (RBAC), FGA, Vault and audit logging are the areas for which leading AI and SaaS companies trust one enterprise-identity platform, by the account of that platform's Claude marketplace listing. The platform is WorkOS, and the claim appears on the page for its official connector, which lets users manage a WorkOS workspace from Claude.